**Q: We restrict which plugin marketplaces developers can add in Claude Code. Teams keep creating new ones on our GitHub Enterprise Server, and listing each repository is tedious. Can I allow the whole server at once?**

Yes. Use the `hostPattern` source type inside `strictKnownMarketplaces`, the managed setting that restricts marketplace sources. It allows all marketplaces from your GitHub Enterprise Server (GHES) instance, so you don't have to enumerate repositories:

```json
{
  "strictKnownMarketplaces": [
    {
      "source": "hostPattern",
      "hostPattern": "^github\\.example\\.com$"
    }
  ]
}
```

Put your own GHES hostname in place of `github.example.com`, keeping the same escaping. The JSON goes in your `managed-settings.json` file or an equivalent MDM policy. This entry controls what developers may add. To register a specific marketplace for them, use `extraKnownMarketplaces`. GHES support in Claude Code applies to Team and Enterprise plans.